**We use no SDK, just raw HTTP. Our service hits `POST /v1/messages`, runs whatever tools Claude asks for, appends the results and posts again. Is there a hosted version of that?**

Yes: Claude Managed Agents. The cycle you describe (repeated `POST /v1/messages` calls, tool calls executed by your code, each result added to the conversation history) is a hand-written agent loop, and Managed Agents replaces most of that code with managed infrastructure. You send events to a session and receive events back, while the session stores the history and runs built-in tools in its sandbox.

It replaces most of the loop, not all of it, since your client still runs any custom tools. The product is in beta, and its beta header is `managed-agents-2026-04-01`.